**Children of the API's `anthropic.messages.create` span**

The `anthropic.messages.create` span that the Claude API emits for a Messages request can have four kinds of OpenTelemetry child spans:

* `anthropic.model_request` spans
* a tool span for each use of a server tool or an MCP connector tool that the API runs in the request
* MCP client spans, except those for tool calls
* an `anthropic.compaction` span for each compaction